**Decision guide: four choices when building on Claude**

The answers here come from the reference set used to evaluate the Claude Cookbook's Retrieval Augmented Generation guide (July 2, 2024).

**Responses are too slow. Does the model matter?**
Yes. Anthropic's Claude models differ in capabilities and performance characteristics, so picking the appropriate one is a way to reduce latency. The choice is a balance among speed, intelligence and cost, and it should be made against the specific needs of the application.

**Should text be shown as it is produced?**
If so, stream it. In the `anthropic` Python library, the method is `client.messages.stream()`, and the text is read by looping over the `stream.text_stream` attribute.

**Is protection against prompt leaks worth adding?**
Two factors decide it. On one side is the risk that sensitive information in the prompt leaks. On the other is the effect on model performance, because leak protection adds complexity. The decision weighs how serious a leak would be against how much the extra complexity could cost in performance.

**How should AWS credentials be supplied when authenticating with them?**
There are two main options:

| Option | What it involves |
|---|---|
| Direct credentials | Provide the AWS access key and secret key, plus `aws_session_token` if wanted, since it is optional |
| Default AWS credential providers | Rely on providers such as the `~/.aws/credentials` file or environment variables |

A developer whose keys already sit in `~/.aws/credentials` or in environment variables can use the second option instead of passing the keys directly.